**Webhook verification cache: lifetime and persistence (MCP Events)**

The webhook verification cache in the MCP Events extension (SEP-3415, created 2026-10-05) records which callback endpoints have confirmed that they want deliveries. It is in-memory, TTL-scoped soft state, like the subscription itself, so after a restart the server verifies the endpoint again on the next subscribe. One exception is mandatory: a server that persists no-expiry subscriptions across restarts MUST persist their verification status with them. Such a subscription resumes delivery without a resubscribe, which leaves no later handshake to rely on.